**Briefing: the privacy-legal plugin in Claude for Legal**

**What it is.** privacy-legal is one of the practice-area plugins in Anthropic's Claude for Legal repository (anthropics/claude-for-legal). Its commands take the form `/<plugin>:<command>`. Anthropic describes all plugin output as a draft for attorney review that is neither legal advice nor a legal conclusion.

**Shared commands.** Like ip-legal, litigation-legal and product-legal, it has a `cold-start-interview` command for learning the practice and a `matter-workspace` command for managing matter workspaces at the practice level:

```
/privacy-legal:cold-start-interview
/privacy-legal:matter-workspace
```

**Assessments.** `/privacy-legal:use-case-triage` decides among three outcomes for a use case: a Privacy Impact Assessment (PIA), a GDPR data protection impact assessment (DPIA), or proceeding. `/privacy-legal:pia-generation` generates the PIA in house format.

**Agreements and requests.** A data processing agreement (DPA) goes to `/privacy-legal:dpa-review`, which auto-detects controller versus processor. A data subject access request (DSAR) goes to `/privacy-legal:dsar-response`, which walks through verifying, locating and assessing, and drafts the response.

**Policy upkeep.** Two commands deal with policy and practice. `/privacy-legal:reg-gap-analysis` starts from a regulation and diffs it against current policy and practice. `/privacy-legal:policy-monitor` is aimed at the privacy policy itself and keeps it current with practice.